Version v6.7.2.26830 of the Zoom Windows Meeting SDK is the stated basis for one of the Zoom plugin's C++ guides. That guide shows quality calls such as `GetVideoConnQuality` and `GetAudioConnQuality` and the `onUserNetworkStatusChanged` callback, and its closing line gives the version number. The document is the service-quality monitoring guide, `service-quality.md`, in the Zoom plugin for Claude within the `anthropics/knowledge-work-plugins` GitHub repository.